Access to a Zoom Contact Center inbox can be assigned to users and to queues, and the Zoom plugin for Claude records separate OAuth scopes for each in its granular scopes reference. Checking which queues have access requires `contact_center:read:list_inbox_queues:admin`; granting and removing that access require `contact_center:write:inbox_queue:admin` and `contact_center:delete:inbox_queue:admin`. Viewing, assigning and unassigning users map in that order to `contact_center:read:inbox_user:admin`, `contact_center:write:inbox_user:admin` and `contact_center:delete:inbox_user:admin`.